Priya runs a nightly Python script that has Claude build small websites, and she wants a terminal line whenever a step is planned or changes state. The Python Claude Agent SDK streams todo activity as structured tool calls. She imports `query`, `ClaudeAgentOptions`, `AssistantMessage` and `ToolUseBlock`, skips every other message and block type, and reacts to `TaskCreate` and `TaskUpdate`. In Claude Code v2.1.268 and later, these tools come by default only on Claude Opus 4.7, Claude Sonnet 4.6, Claude Haiku 4.5 and earlier models, so the `env` entry opts other models in.

```python
import asyncio
from claude_agent_sdk import query, ClaudeAgentOptions, AssistantMessage, ToolUseBlock

async def main():
    try:
        async for message in query(
            prompt="Build a static website and track progress with todos",
            options=ClaudeAgentOptions(max_turns=15, permission_mode="acceptEdits", env={"CLAUDE_CODE_ENABLE_TODO_TOOLS": "1"}),
        ):
            if not isinstance(message, AssistantMessage):
                continue
            for block in message.content:
                if not isinstance(block, ToolUseBlock):
                    continue
                if block.name in ("TaskCreate", "TaskUpdate"):
                    print(block.name, block.input)
    except Exception as error:
        print(f"Session ended with an error: {error}")

asyncio.run(main())
```